**Need a 200K-token document from one call**

*I'm generating a huge reference manual with Claude Opus 5.5, about 200K tokens. The context is 1M, so that fits, right?*

The 1M figure is the context window, and output has its own ceiling. On the synchronous Messages API, Claude Opus 5.5 can write at most 128K tokens, which is short of your target.

A higher limit exists on the Message Batches API. There, Claude Opus 5.5 supports up to 300K output tokens, provided you send this beta header:

```
output-300k-2026-03-24
```

Two conditions apply together: the request goes through the Message Batches API, and it carries that header. The 300K limit is a beta capability. A 200K-token manual is within it, so submit the job as a batch.